About one to two weeks before a semester closes, a clinic using Claude for Law School Clinics (the legal-clinic plugin in Anthropic's claude-for-legal repository) prepares its cases for transfer to the next cohort. Either the professor starts this step, or students who are leaving start it for the cases that are their own. What comes out is a handoff memo for each case plus a summary, and the command that generates them is `/legal-clinic:semester-handoff`.